In Claude Managed Agents (beta), MCP tool output handling deals with very large results from tools on a connected Model Context Protocol (MCP) server. The threshold is 100,000 characters, or about 25,000 tokens. An output that exceeds it is automatically written to a file in the sandbox. The model gets a truncated preview together with the path of that file, and it can read the full content from there.